# Launch checklist: logs, traces and request overrides in a Python Claude API app

Run through these items before shipping an application that calls the Claude API through the Anthropic Python SDK.

**1. Check the value of `ANTHROPIC_LOG` in every environment.** This environment variable switches on the SDK's logging, which goes through the standard library `logging` module.

- `info` records one line for each request.
- `debug` records request bodies as well, so prompts become part of the logs.

Search deployment scripts for a leftover line like this one:

```bash
export ANTHROPIC_LOG=debug
```

Debug output can contain credentials. Wherever that level is enabled, the resulting logs must stay private.

**2. Confirm that a tracer provider is registered if you expect traces.** OpenTelemetry tracing represents operations as spans. The SDK emits one span per request that it sends, on the condition that the application has registered an OpenTelemetry tracer provider. Those spans can then go to your observability platform. If they are absent there, verify the registration first.

**3. Audit each use of `extra_query`, `extra_body`, and `extra_headers`.** These request options add parameters that the typed method signature doesn't list:

```python
client.messages.create(
    model="claude-opus-5-6",
    max_tokens=1024,
    messages=[{"role": "user", "content": "Hello, Claude"}],
    extra_body={"my_param": True},  # placeholder name
)
```

When an `extra_` entry shares its name with a documented parameter, the `extra_` value wins. For security reasons, trace where each such value comes from and allow only trusted input data.